# Computing an S256 Code Challenge: Kotlin and Node.js Compared

In PKCE (Proof Key for Code Exchange), an OAuth 2.0 extension, the client creates a random code verifier and derives a code challenge from it. Under the S256 method, the challenge is the SHA256 hash of the verifier. The PKCE guide in the Zoom plugin, a partner-built plugin in Anthropic's knowledge-work-plugins GitHub repository, computes that hash in Kotlin for Android apps and in Node.js for a hashing test.

Inside the Android `generatePKCE()` function, which returns the verifier and the challenge together as a `Pair<String, String>`, the Kotlin lines are:

```kotlin
val digest = MessageDigest.getInstance("SHA-256")
val hash = digest.digest(verifier.toByteArray())
val challenge = Base64.encodeToString(hash,
    Base64.URL_SAFE or Base64.NO_WRAP or Base64.NO_PADDING)
```

Node.js does the work in one chain from the `crypto` module:

```javascript
const computed_challenge = crypto
  .createHash('sha256')
  .update(verifier)
  .digest('base64url');
```

| Aspect | Kotlin (Android) | Node.js |
|---|---|---|
| Purpose in the guide | Produce the app's challenge | Test hashing with a fixed verifier |
| Hash object | `MessageDigest.getInstance("SHA-256")` | `crypto.createHash('sha256')` |
| Input | `verifier.toByteArray()` | `.update(verifier)` |
| Output encoding | `Base64.URL_SAFE or Base64.NO_WRAP or Base64.NO_PADDING` | `.digest('base64url')` |

The Kotlin code encodes the challenge with exactly the flags that it used for the verifier. The Node.js result is not sent anywhere; it is compared with a known expected challenge, and the two should be equal.

The guide also sets length expectations. A code_verifier may fall anywhere from 43 to 128 characters, while a code_challenge produced with S256 should come out at 43 characters.